Before kicking off a project to cheapen a ski-resort concierge bot without hurting its answers, an engineer wants written exit criteria so the work cannot drag on all season. The bot runs on the Claude API and has an eval.

An eval-driven cost-reduction search has four stopping rules he can adopt:

- **Prompt rounds:** stop when two consecutive variants fail to beat the incumbent (the best configuration so far) beyond the noise band, with a cap of about 3-4 rounds per model.
- **Effort:** stop inside the noise band, judged on aggregate non-inferiority over multiple runs.
- **Model×effort walk:** stop when no unprobed model-and-effort cell projects under the incumbent's cost and the extension trigger is quiet.
- **Overall:** ship when the final joint confirm passes its gates; otherwise report the best gated configuration honestly.

The first two rules both depend on the noise band, the eval's run-to-run variation.